A partner at a small advisory shop doubts that software can run a real multi-hour research job unattended. In his experience, finding likely acquirers takes sustained cross-checking that a quick chatbot exchange can't cover.

OffDeal's setup is a counterexample reported in Anthropic's case study. The AI-native investment bank encoded a banker's expertise into a buyer sourcing skill, a set of self-contained instructions for its agent. With it, a long-running agent built on the Claude Agent SDK works autonomously for up to 4 hours. During that run it researches potential acquirers across all 10 sourcing methods, cross-references its findings and recursively refines its search. The case study says the agent reaches a depth and level of individual vetting that would be difficult to sustain manually across hundreds of candidates.